An organization administrator at a logistics firm keeps an Admin API key in his cleanup scripts. He plans to reuse it to retire a rule that lets an outside workload sign in to Anthropic.

That key will not work. The Claude API's beta Archive Federation Rule endpoint, `POST /v1/organizations/federation_rules/{federation_rule_id}/archive`, does not accept Admin API keys. It requires an OAuth access token with the `org:admin` scope, and there are two ways to obtain one. The first is to log in from the command line:

```bash
ant auth login --scope org:admin
```

The second is a workload identity federation rule, the kind of rule that mints an OAuth access token for an external OIDC identity. Either way, his script sends the token in the `Authorization: Bearer` header of the archive request.